A property-listing copywriter tool on Claude Haiku 5.5 is moving from a long-used AWS account to a fresh one that made its first Claude call on Amazon Bedrock in October 2026. The tool rewrites its system prompt mid-chat, and in the new account those requests return 400 errors.

Changing `system` fails the prefix check, which invalidates thinking blocks whose preceding content changed. For Claude Fable 5.1, Opus 5.5, Sonnet 5.5, and Haiku 5.5, marked "Possible 400 error," the outcome on Amazon Bedrock with `prefix_mismatch_behavior` unset depends on the account's history. The error applies to AWS accounts that first used any Claude model on Bedrock on or after August 31, 2026. Accounts that started earlier can get either the error or no error.

The old account was never guaranteed to stay quiet. The fix is to stop changing `system` and append updates at the end.